**My assistant starts with two tools and unlocks more after the user picks a task. Target is Claude Fable 5.2 via Amazon Bedrock. Good design?**

That design depends on mid-conversation tool changes, meaning changes to the tools after a conversation is underway, and you shouldn't build on that feature here. Anthropic's docs do not list Claude Fable 5.2 on Amazon Bedrock for mid-conversation tool changes, and they don't list Claude Mythos 5.2 on Bedrock for it either. Tool use being GA on Bedrock doesn't change this, because Bedrock serves both models only on `bedrock-runtime` and its general feature list doesn't determine their support. Design the assistant so that it works without relying on mid-conversation tool changes on Bedrock.